Which effort level applies when the main conversation runs on one model and a helper agent runs on another? Since Claude Code 2.1.317, the helper's own model decides: its saved effort level is used, or its default, and the session's level is no longer applied. This change covers both subagents and teammates whose model is not the main conversation's.